**Where is the fallback credit token in a streamed Claude response?**

*My handler streams responses and checks `message_start` for the refusal token. Never finds it. Where should I look?*

Look at the end of the stream. With the Claude API's fallback credit beta, the two refusal fields, `fallback_credit_token` and `fallback_has_prefill_claim`, arrive in the final `message_delta` event. The first is the token that a retry on a fallback model redeems. The second, when `true`, tells you that the retry can continue the refused response.

Your code should therefore read the stream through that last `message_delta` before deciding how to retry. If both fields are `null` there, the refusal has no token, for example because the request neither read from the cache nor produced output that another model can continue.